**What runs in fast mode on Claude Models on Google Cloud (Google managed)? I'm planning a migration there and need to know what carries over.**

Three models do, all through the Messages API: Claude Fable 5.2, Claude Mythos 5.2 and Claude Opus 5.6. For each, fast mode has available status, and you opt in to the higher output speed with `speed: "fast"` on the request.

Two things won't carry over. Claude Opus 5.5 is not listed for fast mode on the Google managed platform, and Managed Agents isn't either. If your workload depends on one of them, the other Google Cloud option, Claude Models on Google Cloud (Anthropic managed), lists fast mode for Claude Opus 5.5 and for Managed Agents.

For budgeting, Google Cloud sets the fast mode prices on the Google managed platform.